**I can't exec into `tunnel-client` because the container is down**

*I'm new to this. Our Claude Enterprise MCP tunnel runs on Docker Compose, the tunnel client never connects, and a colleague said to run `doctor`. The container isn't even running, though.*

With the container stopped, go to its logs. From the install's deployment directory, run `docker compose logs tunnel-client`, and look up the error it prints among the documented tunnel client errors. The `doctor` command is for a container that is running but not connecting:

```bash
docker compose exec tunnel-client /tunnel-client doctor --config /etc/tunnel-client/config.yaml
```

It runs a set of checks, and your job is to fix the one that fails.